**Three things to send after a pause, one message to send them in**

Tests have finished, the user has typed a question, and Claude's last response is still unanswered. On the Claude Messages API with async tools, all three fit in the next `user` message. The test outcome goes in as a late result, a further `tool_result` for the earlier call. The user's words are placed at the very end, after that late result. The unanswered `wait` call gets a plain `tool_result` of its own, for which a running status isn't allowed.